**Is reasoning lost in both directions of a fallback?**

No. Going out, the loss is certain: when Claude Fable 5.2 declines and a permitted fallback model such as `claude-opus-5` takes over, the fallback model answers without the declining model's reasoning. Coming back is different. If the conversation later returns to the model originally requested, that model can read what both models thought. One limit applies, because some pairs of models work only on certain cloud platforms. Those platforms are named in Claude Platform's guide to Preserved thinking.